**Claude Opus 5.6 announcement**

The announcement for Claude Opus 5.6 is the model's launch post, published on anthropic.com at https://www.anthropic.com/claude-opus-5-6-and-sonnet-5-6. Claude Opus 5.6, with the Claude API model ID `claude-opus-5-6`, was released on December 21, 2026. The launch post is distinct from the model's system card, which covers safety evaluations and deployment decisions, and from the Claude Platform migration guide, which helps move code from an earlier model.